When an accepted risk takes effect, someone should review it once. The Compliance API's daily Security posture check catches that moment for a control with a stored `accepted_risk` activity whose response entry had a `null` `attestation` and a `status` of `passed`, `matches_profile`, or `exceeds_baseline`. You kept a stand-in record for that state. The attestation then appears with the status `failed_check_accepted_risk`, which resolves the record and calls for one review flag. The record is the row 9 placeholder.